**Minimum arguments for `anthropic_beta_vault_credential`? And can I move one to another vault?**

Two arguments are required on this Anthropic Terraform provider resource. `auth` holds the credential's authentication configuration, and `vault_id` is a string identifying the vault in which the credential gets created. Moving is not an in-place operation: `vault_id` cannot be updated, so pointing it at a different vault makes Terraform replace the resource, destroying the existing credential and creating a new one. The remaining arguments you can set, `betas`, `display_name` and `metadata`, are optional.